Making a person consciously read a command before it runs is how a Model Context Protocol (MCP) client's consent dialog works against social engineering during one-click local server installation. Review can still be defeated, since an advanced attacker may obfuscate a command so that it looks legitimate. Both the benefit and the caveat are stated in SEP-1024, "MCP Client Security Requirements for Local Server Installation," created 2025-07-22. That proposal is Final and reflects the design as accepted, without any changes made to the protocol after finalization.